**How an unanswered PagerDuty page moves to the next responders**

When nobody acknowledges a PagerDuty incident, paging advances one step at a time. The schedules or users listed together in one step are all notified at the same moment. If the incident remains unacknowledged after that step's wait, the following step fires. The wait is set by `escalation_delay_in_minutes`, the group notified together is `targets`, and the ordered sequence of steps is the escalation policy's `escalation_rules`. This behavior is described in the PagerDuty API reference that ships with the pagerduty-api skill in Anthropic's claude-tag-plugins repository.

```
"escalation_rules":[{"escalation_delay_in_minutes":10,"targets":[...]}]
```